# Pairing session: "Why does my key say REDACTED?"

Two developers are looking at a terminal where one of them has just used `ant`, the CLI for the Claude API, to list agents, a beta resource:

```bash
ant --debug beta:agents list
```

**Noor:** Something has replaced my credential. The request has a line reading `Authorization: Bearer <REDACTED>`. Is that why I'm seeing odd results?

**Felix:** That placeholder comes from the debug printer. `--debug` masks API keys in what it displays. The line tells you that the credential goes out as a bearer value in the `Authorization` header, with the key itself hidden.

**Noor:** I assumed `--debug` was a summary of some kind.

**Felix:** It prints the exact HTTP request and the exact response, and for each one you get the headers and the body. All of that goes to stderr. The command still does its job, so you listed your agents and traced the call in one run.

**Noor:** Then I can use it to settle which headers went out?

**Felix:** Yes, that is how you check. `Anthropic-Beta`, `Anthropic-Version` and `Authorization` are all in the request part of the trace. You can read the first two values in full. For the third you can see that the header was sent and that it uses the bearer form, but not which key it held.

**Noor:** And for the odd results?

**Felix:** Scroll past the request and read the response headers and body, because they show what the API actually returned.